Take a chat that began on Claude Sonnet 5 and now continues on Claude Opus 5.6. An edit to its history can be rejected only when the conversation already contains blocks from a model with preserved thinking, for instance Claude Opus 5.6 itself. The same holds for chats coming from Claude Opus 5, 4.8, 4.7, 4.6, 4.5 or 4.1. None of these starting models tests whether content ahead of a resent thinking block has changed. That test, which Claude Opus 5.6 applies, is the prefix check.